`HTTP_PROXY` should stay unset on a Claude Enterprise MCP tunnel stack that sits behind an HTTP forward proxy, and `NO_PROXY` is unnecessary there. The reason is scope: the forward proxy, whose address goes in `HTTPS_PROXY`, handles only the stack's connections to Anthropic. Other outbound connections, with image pulls as one example, don't use it and require a separate path out of the network.